A contributor is writing a skill for Anthropic's small-business plugin that cannot run without the owner's accounting records. He tested it against only one bookkeeping product and is about to list that product as the requirement.

The plugin's connector-neutrality rule (`shared/connector-neutrality.md`) says "Gating is by category, never by vendor." Gating means the condition a skill sets on which tools must be connected. Because connectors in a category are peers, the skill states its need this way:

```
a ledger (MYOB, NetSuite, QuickBooks, Xero, or Zoho Books)
```

Any one of the five opens the gate, so an owner on NetSuite qualifies just as an owner on QuickBooks does. The router, which picks a skill from the owner's plain-English request, has a connector map written the same way. The contributor replaces the single product name with the category line.